Halfway through the billing cycle, a hobbyist's chat bot for a tabletop gaming group stops answering. She funds it only with the monthly allowance from her Claude Max plan, and she worries that further use will appear as a charge on her subscription.

It won't. When a Claude Console organization linked to a Max, Ultra, or Team plan has no credits left, Claude API requests stop until the next monthly API credits arrive. Usage is never charged to the Claude plan.

She can wait for the next $100 USD credit, and the bot stays offline until then. To resume sooner, she opens the Billing page in the Console (`platform.claude.com/spending/billing`) and either purchases credits or turns on auto-reload, which adds credits to the purchased balance.